The Claude enterprise search project, called "Ask Your Org" and offered on Team and Enterprise plans, has a guided onboarding flow that recommends a few connectors, which are links to work apps that Claude can search. Those recommendations are not a limit. Users can add the connectors available through Settings > Connectors, and they can also add custom connectors if their organization permits it.